**We're about to turn on channel-only access for a Slack channel in Claude Tag. What happens to the credentials in our workspace and org Bundles?**

That channel won't be able to use them. Channel-only access cuts it off from Bundle credentials at the workspace level and at every wider level, which means Slack defaults and organization Bundles as well.

There's a related effect on allow entries, the domain entries that let requests through. Ordinarily, in an Anthropic-hosted environment, a request matching both an allow entry and a credential gets the credential. In a channel-only channel, it can be sent without one. Avoid adding allow entries for requests that a credential already matches. Domain entries are managed through the Claude Tag API, a beta limited to Claude Enterprise organizations.